**Three Scales of Rowan's Future: A Comparison of Rocket Money's Views**

Two Rocket Money executives told Anthropic in a Q&A where they expect Rowan to go. Rowan is the company's Claude-based financial assistant, reached by text message. Their forward-looking remarks address three different scales.

| Scale | Speaker | View | Illustration |
|---|---|---|---|
| One person's mental load | Chase Adams, VP of AI Engineering | AI is best used to carve out small things people carry in their heads and shouldn't have to. | Three birthdays land in one month, and the budget should flex for it. |
| One person's set of agents | Aaron Dignan, VP of Product & AI | People will eventually hire a handful of specialized agents for major life roles. | Even a billionaire wouldn't hire one person for food, health, money and business. |
| One agent's traffic to a company | Aaron Dignan | At high volume, the best move is to agree to work at the API layer. | Rowan hypothetically calls a company's line 30,000 times a day. |

At the smallest scale, Adams said that people do this kind of remembering in their heads, do it badly and feel stress over it. His claim is that Rowan can take such items off a user's plate.

Dignan framed the middle scale as Rocket Money's hypothesis, and he set it against the alternative of a single agent for everything. The billionaire comparison is his reasoning for why the roles would be divided among several agents.

The largest scale depends on a condition: Rowan must first be taking action at scale. If it were phoning one company that often, Dignan said, then at some point it would make sense to agree to handle the work programmatically on users' behalf.